To create, fetch or list candidates from Claude, there are `create_candidate`, `get_candidate` and `list_candidates`. Putting a candidate on a job uses `add_candidate_to_job`. Comments are handled by `add_candidate_comment` and `list_comments`, and tagging by `add_tag`. For applications, `get_application` and `list_applications` are available. These nine tools belong to the Teamtailor plugin in the Claude marketplace.